**Q: New to the Claude Enterprise analytics API. How far back can I pull per-user cost, and what format does the start date need?**

On the legacy `GET /v1/organizations/analytics/user_cost_report` endpoint, the start is the required `starting_at` query parameter. It is inclusive and must be an RFC 3339 timestamp that carries a timezone, such as `2026-03-01T00:00:00Z`.

Two limits control how far back it can go. First, it cannot be earlier than 2026-01-01T00:00:00Z. Second, on the first page of results, it must fall on a UTC day no more than 456 days before the current UTC day. Both must be satisfied.

```
GET /v1/organizations/analytics/user_cost_report?starting_at=2026-03-01T00:00:00Z
```

You need a Claude Enterprise plan and a key with the `read:analytics` scope.